**How a result points back to the call that asked for it**

A tool's output travels to Claude in a later Messages API request than the one that produced the call, so the output needs a reference to its origin. The tool name and the arguments do not serve as that reference. Instead, Claude gives every `tool_use` block a unique identifier, and the application repeats that identifier unchanged on the `tool_result` block. The two values must match. On the call side the field is `id`, and on the result side it is `tool_use_id`. Python code writes the pairing like this:

```python
"tool_use_id": tool_use.id
```